Checking every Claude Enterprise member's email and role from Python takes one environment variable and a short loop. Put the Admin API key in `ANTHROPIC_API_KEY`, then run:

```python
client = anthropic.Anthropic()

users = client.organization.users.list(limit=20)

for user in users:
    print(user.id, user.email, user.role)
```

Members come back with the newest first, and the SDK loads more pages as the loop advances. The Python SDK method doing the work is `client.organization.users.list`.